`{}` is a valid body for `POST /v1/user_profiles` on the Claude API:

```json
{}
```

The request creates a user profile, the record that lets Anthropic tell one end customer's requests apart from others, and the response returns that profile with its `uprof_` ID. An empty object works because every field of a user profile is optional. A name, metadata and similar details can be added, but creating and using the profile requires no identifying information about the end customer.